`client.messages.create()` in the Python SDK needs little to make a valid call to Claude Opus 5.6. The request below names the model, an output limit, one user message and an effort level, which controls how much the model thinks. It sends no `thinking`, no `tool_choice`, no sampling parameters and no prefilled assistant turn.

```python
client = anthropic.Anthropic()

response = client.messages.create(
    model="claude-opus-5-6",
    max_tokens=4096,
    messages=[{"role": "user", "content": "Compare queues and event streams"}],
    output_config={"effort": "medium"},
)
```

The `max_tokens` value of 4096 is a low output limit and should be revisited when the code is copied.